An operations director has five minutes between meetings to look over supplier quotes for a casting job, and wants the answer before the arithmetic. The bid comparison page written by the supplier-quote-request skill of Claude for Manufacturing leads with the recommendation and has five parts in order:

1. The provisional recommendation: the bid, the reason, the main tradeoff, and every requirement still open before an award.
2. The next step, as a question.
3. The comparison table per quantity break, with its Readiness column showing "ready for buyer review" or "provisional".
4. Draft supplier emails, not sent.
5. Detail, collapsible but never removed: per-prerequisite readiness evidence, the figures block and calculations, the bid records summary, and sources.

The director can read the first two parts now and expand the detail later to check a figure.